Up-front thinking is the reasoning a Claude model does before its reply starts, and some models on the Claude API accept a setting that turns off only this part, at some effort levels. The setting acts on time to first visible output, the wait until a user sees something. Its benefit is narrow: it helps only where replies would otherwise open with a long think. It can also cost quality, so it needs a check on the application's eval.